Lena, a chief technology officer, is reviewing tools for the coming quarter. She wonders whether a security integration for Claude would only help her junior programmers or would also matter to the director who runs the company's whole security program.

According to its Claude marketplace listing, Mend AppSec MCP is meant for both ends of that range: the individual developer fixing an issue and the security leader managing an application security (AppSec) program. The listing says it puts the right Mend context into the workflow where decisions are being made.

The listing names four outcomes it aims to help teams reach. Teams should be able to prevent new risk, resolve existing findings faster, prioritize what matters, and demonstrate measurable security progress. These are the listing's stated goals, and Lena can weigh them against what her developers and her security director each need.